Why would a request for a printable recital program come back with "bash" in its block names? A developer writing scheduling software for music schools never asked Claude for shell commands and suspects a misconfiguration.

These names are expected. The program is produced by an Agent Skill, here the PDF Skill `pdf`, in a Claude Messages API request with the code execution tool enabled. That tool runs the Skill's code through its Bash sub-tool, and the result types are named after it. A generated file is nested three layers deep:

- The response content holds a `bash_code_execution_tool_result` block.
- That block's content has the type `bash_code_execution_result`.
- Its inner content holds `bash_code_execution_output` items, which are the generated files and carry a `file_id`.

These are result types returned by current code execution tool versions, such as `code_execution_20260521`. The `file_id` is what the Files API needs to download the program.